Sanjay is a DevOps engineer whose team runs its tests and checks in a continuous integration (CI) pipeline. When something happens in the repository, a teammate opens Claude Code locally and asks for help by hand. Sanjay wants Claude to be a step in the pipeline the team already operates.

The GitHub Actions integration for Claude Code is the match. It runs Claude in the team's CI pipeline on repository events, so the work happens where their other automation lives.

A second Claude Code feature also reacts to GitHub. A cloud scheduled task (formerly a routine, in research preview) with a GitHub trigger runs on events such as pull requests or releases, but it executes on Anthropic-managed cloud infrastructure, or on an organization's self-hosted environment when routed there. Sanjay's requirement is that Claude run inside CI, so he chooses GitHub Actions.